# Questions about `origin` fields in the TypeScript Agent SDK

`origin` records the provenance of a user-role message. A `peer` origin describes another Claude Code agent, and a `task-notification` origin describes a delivery with no fresh user prompt.

**Which field tells runs of one background task apart?**
Use `runId` on the `task-notification` origin (TypeScript Agent SDK v0.3.292 or later). One `task_id` can cover several runs, as when Claude resumes a subagent. `runId` equals the run's `run_id` when its notification arrives as a user message, and a late notification keeps the earlier run's ID even after the next run starts.

**Why is `senderTaskId` missing from a peer message?**
Claude Code sets it to the sender's agent ID, and it is absent for a cross-session peer, meaning another of your sessions.

**What is `fromMode` for?**
It gives the sending session's permission class, `bypass` or `prompting`. The receiving session's Claude Code reads it when applying the inbound controls (Agent SDK v0.3.234 or later).

**Can `verifiedPeerPid` authenticate a sender?**
No. From Claude Code v2.1.216 it holds the kernel-verified ID of the process that connected to the cross-session messaging socket, taken from the connection and not the payload. It is provenance: a forwarding process appears in place of the author, and IDs can be reused. Treat a cross-session message without it, as on Windows or off the socket, as unverified.

**Is `name` the raw display name?**
Claude Code (v2.1.205 or later) removes Unicode control, format, surrogate, and line or paragraph separator code points, trims, and caps it at 64 code points with an ellipsis.

**Is `body` all that Claude can read?**
Not necessarily. `body` (v2.1.205 or later, sometimes absent) is the text inside the `<cross-session-message>` or `<agent-message>` tags of `message.content`, which can also hold notes from Claude Code or the desktop app.